In Atlan's Analytics Agent plugin, `analytics-build` is the skill that sets up, resumes or hands off metrics on the user's data. It is used for metrics in the `.atlan-analytics/` folder. Its uses include a metric's details, SQL or checks, seeing what is ready, saving, and creating a new workspace.